An identity and access engineer has given each of his company's AI agents a carefully checked set of permissions. His alerts watch for break-ins that exploit software flaws. He believes the job is done, but Anthropic's guide "Zero Trust for AI agents" points to two gaps. According to the guide, traditional access controls won't prevent agents from misusing legitimate permissions. An agent that interprets goals and selects tools can misuse access it was properly granted. The guide also says monitoring needs to account for attacks designed to succeed through persistence rather than exploitation. For this engineer, that means his permission checks leave agent misuse unaddressed, and alerts tuned only to exploited flaws can overlook attacks that win by persisting.